# How to prepare a Claude Code project before the first task

A project in Claude Code Projects (public beta on Pro, Max, Ultra, Team, and Enterprise plans) carries context from thread to thread in three ways: its repositories, files, and environment; its instructions; and its memory. Each is set once.

1. **Add repositories and pick the environment.** Use **Project settings > Environment**, or ask Claude in the project conversation to add a repository. Every cloud thread clones these repositories and runs in the project's cloud environment.

2. **Add files and folders.** Put them in the project's **Context** tab. Cloud threads can read them under `/mnt/project-files`.

3. **Write the project instructions,** the brief each new thread starts from, in **Project settings > General > Project instructions**. Answer five questions:
   * What is the project for?
   * Where does work happen: which repositories, which starting branch, what pull request names? For example, "Branch from main and open one draft pull request per thread."
   * How does a thread check its work before calling it done? For example, by running `make test` and `make lint`.
   * What happens when something is missing? For example, say exactly what's missing and stop, with no substituting, mocking, or guessing.
   * What needs your go-ahead? For example, merging, force-pushing, or changing CI configuration.

4. **Confirm that memory is on in claude.ai.** Project memory holds Claude's notes on requirements, decisions, and pitfalls, and Claude can read and save it only when memory is on. If it's off, turn it on in the Capabilities page of your claude.ai settings, restart Claude, and start a new thread. Team or Enterprise users who can't turn it on need an Owner to allow memory for their organization or role.